**Less time enforcing processes, more time improving them**

Leaders and admins can shift effort from enforcing processes to improving them once their team's context reaches Claude in each interaction where it applies, according to Anthropic. The mechanism it describes is plugins, the role-specific packages of skills, connectors, slash commands and sub-agents: whatever context a team defines in them is carried into relevant work. As the team keeps building plugins and sharing them, Anthropic says, Claude turns into an expert across functions. This is Anthropic's own account, given in the README of anthropics/knowledge-work-plugins.